Hana's game studio runs on Windows, and its programmers use Claude Code inside WSL2. She deployed the company's Claude Code policy on the Windows side, yet sessions in WSL2 behave as if it didn't exist. She is considering copying the rules into each programmer's Linux environment by hand.

A setting covers this case. When a managed policy is deployed on Windows, setting the `wslInheritsWindowsSettings` key to `true` makes Claude Code in WSL2 read that policy. The key goes in one of two places: the HKLM registry or the Windows managed settings file.

This matters when the policy requires Bash sandboxing, which limits where Claude's shell commands can write and which servers they can reach, because on Windows it runs only in WSL2. Hana should also install `bubblewrap` and `socat` in each WSL2 setup, since sandboxing needs both packages there.